# Decision guide: where should an instruction go when CLAUDE.md gets long?

Claude Code loads a project's CLAUDE.md, a markdown file of standing instructions, in every session. The file should stay under 200 lines, since longer files use more context and reduce adherence. When yours outgrows that, choose a destination by asking what you want to achieve.

**The instruction matters for only part of the codebase.** Move it into a path-scoped rule in `.claude/rules/`. Such a rule loads only when Claude works with matching files, so this is the option that cuts what loads in every session.

**The file is hard to navigate, or the content already exists elsewhere.** Use an import, written as `@path/to/import`:

```text
See @README.md for project overview and @package.json for available npm commands for this project.

# Additional Instructions
- git workflow @docs/git-instructions.md
```

Claude Code expands each referenced file and loads it into context alongside the CLAUDE.md. Imports are therefore an organizing tool only. They don't lower the context cost, because the imported text arrives together with the file that imports it.

**The instruction is a private preference for this project.** Put it in a `CLAUDE.local.md` file at the project root and add that file to `.gitignore` so it isn't committed.

**The preference is private, and you use several git worktrees of the repository.** A gitignored `CLAUDE.local.md` exists only in the worktree where you created it. Keep the instructions in your home directory and import them:

```text
# Individual Preferences
- @~/.claude/my-project-instructions.md
```

From a project-level memory file this import is external, so expect an approval dialog on your first interactive terminal session.